**Could someone give me a copy-paste curl command for deleting a skill version straight against Anthropic's API? I've got an API key and that's about it.**

Set `SKILL_ID`, `VERSION` and `ANTHROPIC_API_KEY` in your shell, then call the Claude API's beta Delete Skill Version endpoint like this:

```bash
curl https://api.anthropic.com/v1/skills/$SKILL_ID/versions/$VERSION \
    -X DELETE \
    -H 'anthropic-version: 2026-10-21' \
    -H "Authorization: Bearer $ANTHROPIC_API_KEY"
```

The `-X DELETE` flag sets the HTTP method, and your API key travels as a bearer token in the `Authorization` header. This command doesn't send the `skills-2025-10-02` beta header, so `VERSION` should hold the version ID rather than a Unix epoch timestamp.